On-call engineers at a telecom carrier ask a staff-only assistant which runbook matches an alarm. It calls Claude through the Claude API and Claude Platform on AWS, and the carrier already has legacy zero data retention (Legacy ZDR). The team wants a newer model while staying on that arrangement.

The route is the data retention exemption. Covered Models, such as Claude Opus 5.6 and Claude Fable 5.2, require 30-day retention unless the organization qualifies otherwise. An organization that already has Legacy ZDR can apply for the exemption to use supported Covered Models under Legacy ZDR.

Two limits apply: it is for internal use, which suits a staff-only tool, and it concerns supported Covered Models only. The application covers the Claude API, Claude Platform on AWS, and Claude Models on Google Cloud (Anthropic managed), so both of the carrier's platforms are included.